**I'm fairly new to crypto accounting, and TRES Finance is showing me FIFO, LIFO, AVG and FIFO_IMPAIRMENT. What does each one actually do?**

They are cost basis strategies, the methods for costing the acquired lots of an asset when you sell. The tres-cost-basis skill in the TRES Finance plugin for Claude Code defines them this way. FIFO means first-in, first-out: the earliest acquired lots are sold first. LIFO means last-in, first-out: the most recently acquired lots are sold first. AVG uses the weighted average cost across all lots. FIFO_IMPAIRMENT is FIFO with support for impairment accounting, which the skill describes as meant for organizations using impairment write-downs. TRES Finance also offers two further strategies, MAX_GAINS and MAX_LOSSES.